Key terms, the termination clause, the payment schedule: a reviewer working through `contract.pdf` keeps coming up with new things to ask Claude. Uploading the PDF again for each request is unnecessary. Store it once, keep the ID that comes back, and reference it in every Messages API request. In Python, where `uploaded` is the result of `client.files.upload`, each request includes this block:

```python
{"type": "document", "source": {"type": "file", "file_id": uploaded.id}}
```

The file persists until it is deleted or reaches its optional expiry, and a message that references an expired file fails. This reuse by `file_id` is what the Claude Files API provides.